The `example-skill` template in Anthropic's claude-plugins-official repository closes with five best practices for Claude Code skills:

- Keep skills focused on a single domain.
- Write descriptions that clearly indicate when to activate.
- Include reference materials in subdirectories for complex skills.
- Test that the skill activates for expected queries.
- Avoid overlap with other skills' trigger conditions.

Trigger conditions are what a skill's `description` field in SKILL.md states about when Claude should use it.